Three analysts at a small advisory firm each prefer a different AI assistant. One works in Claude, another in ChatGPT, and the third writes code in Cursor. Their manager wants a single feed of rankings, estimates and market news that all three can reach.

Zacks Connect AI fits that arrangement, according to the Zacks Data listing in the Claude marketplace. The listing calls it a Model Context Protocol (MCP) server and says that it plugs four kinds of information into an agent: the Zacks Rank, estimates, fundamentals and market news. Claude, ChatGPT and Cursor are named as agents that it works with, along with "other MCP-compatible agents." All three of the firm's assistants are therefore covered by name.

The analyst who uses Claude can start from the "Add to Claude" link at claude.com/marketplace/plugins/zacks-data.